A full dated model ID is what pins a Claude 4.5 model on the Claude API. With `claude-haiku-4-5-20251001`, the underlying Claude Haiku 4.5 model stays constant for the lifetime of that ID. The shorter `claude-haiku-4-5` is a convenience alias that points to the most recent dated snapshot of its minor version, and the constancy guarantee does not reach it. That guarantee is attached to model IDs only.